**No mod toasts while a pane is open in Claude Code**

If your Claude Code mod's toast stays invisible while some pane is on screen, that pane may be holding toasts. This happens when the mod that opened it, yours or another one, passed `holdToasts`. The quick way out is to close the pane. When you own the pane and need it to remain open, edit the `$.ui.open` call so it no longer includes `holdToasts`, then open the pane a second time.